Kenji, a researcher writing up results from a demo coding agent, needs to state which model it defaults to. He searches the code and finds files that disagree.

LEARNINGS.md in Anthropic's archived riv2025-long-horizon-coding-agent-demo repository documents this inconsistency across four locations, masking parts of two IDs:

| Location | Value |
|---|---|
| `Makefile` `DEFAULT_MODEL` | `us.anthropic.claude-opus-4-6-v1` |
| `bedrock_entrypoint.py` fallback | `us.anthropic.claude-opus-4-6-v1` |
| `src/config.py` constant | `us.anthropic.claude-sonnet-4-5-XXXXXXXXXX-v1:0` |
| `docker-compose.yml` | `claude-opus-4-5-XXXXXXXX` |

The first two matched. `src/config.py` used a different model, Sonnet where those used Opus, and a different ID format that included a `:0` version suffix. `docker-compose.yml` held a `claude-opus-4-5` ID in a non-Bedrock format. LEARNINGS.md says the `Makefile` value should be canonical, but with the defaults in conflict, Kenji has to check which one his run actually used.